**We keep bumping into our Claude rate limits and just reworked our prompt caching. Can usage reporting tell me whether that helped?**

It can. Data from the Usage and Cost API supports rate limit optimization: you use it to tune features such as prompt caching, or specific prompts, so your allocated capacity is spent efficiently. The usage endpoint, `/v1/organizations/usage_report/messages`, measures uncached input, cached input, cache creation, and output tokens.

The same data lets you monitor product performance, measure whether a system change improved it, and set up alerting. This is the legacy API for Claude Console organizations, and it takes Admin API credentials. New integrations should use the Usage and Cost Analytics API (beta).